Varying a user-generated content (UGC) ad in a controlled way, whether by hook, creative angle, proof, call to action (CTA), length or format, is the purpose of one skill in UGC Video Ads Skills - Automations.app. The Claude marketplace listing states that production feasibility and experimental clarity are preserved in the designs. This skill is called `ugc-creative-variants`.